**Making agent mock answers repeatable in CI**

Replies from a `type: agent` MCP mock are generated by the judge model and vary between runs of Claude Code's `claude plugin eval` (v2.1.269 or later). A saved recording removes that variation for a matching call: when the identical call comes up again, it is served from the recording without calling a model. To get this, copy the recording into its `.replay/<server>/` directory, then add `mocks/.replay/` to version control alongside the other files in `mocks/` so CI uses the same answers.